For months, a ski-resort snow report generator has had Claude format charts in its sandbox with `code_execution_20250825`. Now the developer wants Claude to pull fresh snowfall figures from the web too, and wonders if the sandbox entry can stay as it is.

It needs an update. On Claude Platform, the current web search and web fetch tools (`web_search_20260209`, `web_fetch_20260209` and later) require `code_execution_20260120` or later as their code execution version. Code execution is the tool that runs Bash commands and file operations in a sandboxed container. In the Python SDK, the updated entry is:

```python
{"type": "code_execution_20260120", "name": "code_execution"}
```

`code_execution_20260521` also satisfies the requirement. Every supported model accepts both, each version builds on the previous one, and no `anthropic-beta` header is required.